A privacy lawyer needs a brief on a new rule by Thursday. A colleague at another firm recommended an add-on for legal teams, but at his company an admin manages plugins and it isn't available yet.

He can go ahead anyway. The Regulatory Legal plugin is optional for drafting a compliance brief in Claude Cowork, and a plain prompt works without it. He adds a folder holding the regulation, product descriptions and policies in the Claude desktop app, then sends:

```
Read this regulation against our product descriptions and current policies. Draft the compliance brief: what changed from the prior rule, which provisions apply to us and why, and for each what we need to do and by when. Save it to the folder for product and compliance leads.
```

The plugin supplies `/policy-diff` and other regulatory-change skills as a starting point, but this prompt does not depend on them.